**Quick check: I put only `X-Api-Key` in the swap list for the egress gateway (self-hosted Claude Managed Agents). Correct?**

Not quite, because `Authorization` belongs in that list too. The egress gateway replaces a sandbox's placeholder with the real value of an environment variable credential, and by default it does so only in the `Authorization` header. To allow more headers, you list them together with `Authorization`, so your list should name both `Authorization` and `X-Api-Key`.

The server setting is `egress.swap_header_names`. For the Docker Compose stack, set `CMA_EGRESS__SWAP_HEADER_NAMES` in the `.env` file instead. Don't add an `egress` section to `compose.config.yaml`, since the gateway's Compose file sets the server's other `egress` settings. Whatever you list, the swap still applies to headers only, never to URLs or bodies.